# How to let Claude reach a host in Claude Tag (Python)

This procedure adds an allow entry to a Claude Tag Bundle. An allow entry is a domain entry that lets Claude's network requests reach the hosts it names. The Claude Tag API is in beta and serves Claude Enterprise organizations only.

**1. Gather what you need.** On top of the general Claude Tag API prerequisites, put an Enterprise Admin API key in `ANTHROPIC_API_KEY`. Creating an entry is a change, so the key needs `write:claude_tag`; reading entries takes `read:claude_tag`. Find the Bundle's ID, which starts with `capp_`.

**2. Attach the Bundle.** Attach it to each channel or workspace where its entries should apply.

**3. Create the entry** with the Python SDK:

```python
client = anthropic.Anthropic()

domain = client.beta.organization.claude_tag.bundles.domains.create(
    "capp_011CZkZjLP1cWxj5EtMmdgbq",
    match={"hosts": ["status.example.com"]},
    action={"type": "allow"},
)

print(domain.id)
```

**4. Check the defaults in the response.** The API returns the new entry with its ID and every default filled in:

```json
{
  "type": "bundle_domain",
  "id": "apr_01Tk7mWb4XcQ9dF2yLs8Vn3e",
  "bundle_id": "capp_011CZkZjLP1cWxj5EtMmdgbq",
  "match": {
    "hosts": ["status.example.com"],
    "ports": [443],
    "methods": ["GET", "HEAD", "OPTIONS"],
    "path_patterns": null,
    "condition": null
  },
  "action": { "type": "allow" },
  "read_only": false,
  "created_at": "2026-12-16T10:12:45Z",
  "updated_at": "2026-12-16T10:12:45Z"
}
```

The call sent only hosts, yet `ports` and `methods` came back populated. An allow entry defaults to `GET`, `HEAD`, and `OPTIONS` on port 443. The `id` carries the prefix `apr_`.

**5. Adjust the match if needed.** A wildcard host covers subdomains, and path patterns limit the entry to some paths.